A school's timetable-building agent was halted right after a model call returned nothing. The developer plans to bring it back and open with "change nothing until I say so." That message might arrive too late. On a self-hosted Claude Managed Agents server, when a session's most recent model call failed or was empty, the next message can cause the server to retry that call, and the agent can use tools before it has read the new text. A tool result that arrives late or twice can likewise restart a failed model call.

Archiving the session rules out both paths, but it is permanent and can lose `/workspace`. To keep the session, the developer holds back applications and self-run workers until an administrator has ended the unfinished turns with `user.interrupt` events after the unpause.